Every night a .NET job asks Claude to tidy a library's catalogue records, and the developer wants to give that work a token allowance. A search of the non-beta request types turns up nothing that looks right.

Task budgets are the feature, and in the Claude API C# SDK they are beta. The types therefore live in `Anthropic.Models.Beta.Messages`, and the request is sent with `client.Beta.Messages.*`. The budget is nested inside an output configuration object: a `BetaOutputConfig` whose `TaskBudget` property holds a `BetaTokenTaskBudget`.

```csharp
using Anthropic.Models.Beta.Messages;

new BetaOutputConfig
{
    TaskBudget = new BetaTokenTaskBudget { ... }
}
```

The rest of the request follows the beta shape. It uses the `MessageCreateParams` from the beta namespace, `BetaUserMessageParam` for user messages, and the `Betas` list for the `anthropic-beta` header value that beta features sit behind.